Supplied certificate material for a Claude Enterprise MCP tunnel comes in two forms, and each has its own certificate authority (CA) replacement path.

- A server certificate (Helm: `serverCertSecret`; Docker Compose `setup` service: nothing) leads to "Replace the CA of your server certificate".
- A CA plus its key (Helm: `caSecret`; Docker Compose `setup` service: `--ca-dir`) leads to "Replace your own CA".

Installs made with Kustomize or `kubectl apply` always take the server certificate path and use its Helm steps.